**Decision guide: shaping an interactive setup command**

Authors of Claude Code slash commands can collect settings with the AskUserQuestion tool, which presents the user with multiple-choice questions. The command-development skill in the plugin-dev plugin (anthropics/claude-plugins-official) has an interactive-commands reference with patterns for several situations.

**Do users want different amounts of detail?** Use Progressive Disclosure. Begin with "How would you like to set up?" under the header "Setup type". A user who picks Quick gets recommended defaults and minimal questions, one who picks Custom is asked every available configuration question, and one who picks Guided receives extra explanation and recommendations.

**Do later settings depend on earlier ones?** Use Build Configuration Incrementally (`allowed-tools: AskUserQuestion, Write, Read`). It runs in four phases: collect core settings and save them to `.claude/config-partial.yml`, review them while showing which further settings each choice requires, ask detailed questions based on the Phase 1 answers and merge the results, and present the complete configuration for final review.

**Can the answers produce a broken setup?** Use the Validation Loop (`allowed-tools: AskUserQuestion, Bash`). After gathering settings, the command checks that required dependencies are available, that the settings are compatible with each other and that no conflicts exist. On failure it shows the errors and offers Fix, Override or Cancel, and then retries, proceeds or exits according to the answer.

**Can more than one option apply to a question?** If the user might want any combination, as when enabling logging, metrics, alerts and backups, set `multiSelect: true`. If only one choice can hold, leave the question single-select. The reference's example of misuse is a multi-select "Which database engine?", since only one database engine can be used.